A chat interface that displays Claude's reply as it streams in also receives the report on cleared context. When the Messages API request uses context editing (in beta on the Claude API, header `context-management-2025-06-27`), the list of applied edits travels in the same event that delivers `stop_reason`, `stop_sequence` and `usage`. A stream handler should therefore look for `context_management.applied_edits`, the array describing cleared thinking blocks or tool results, in the final `message_delta` event.